Dana runs a small skincare brand and already uses Claude for much of her daily work. She advertises on short-form video and wants to know whether Claude has an add-on that handles ad campaigns on TikTok, from setting them up to studying how they did.

The Claude marketplace lists a plugin called TikTok for Business. Its stated purpose is to "Create, manage, and analyze advertising campaigns on TikTok," which covers the three stages that Dana cares about: building a campaign, running it and reviewing it afterward.

To get it, Dana opens the plugin's page at claude.com/marketplace/plugins/tiktok-for-business. The page has an "Add to Claude" link, which opens in a new tab, and it describes the server behind the plugin and the tools that the server provides.